Sessions created after a backup was taken can lose their files, before you get the chance to copy them, if self-hosted Claude Managed Agents is still running on Kubernetes when the restored database takes the current one's name. To avoid that loss, halt the entire deployment ahead of this database swap. The servers go down last. Before them come the sandbox pods and the dispatcher, which is the service in charge of sandboxes.